The Fable family is covered for task budgets on Claude Platform on AWS, while the Mythos family is not. The Fable models are Claude Fable 5.2, Claude Fable 5.1 and Claude Fable 5. Task budgets, in beta on the Messages API, tell the model an advisory token total for an agentic loop. The same trio is listed on the Claude API, Claude Models on Google Cloud (Anthropic managed and Google managed) and Microsoft Foundry (hosted on Anthropic). Microsoft Foundry (hosted on Azure) lists none of the three.